**Q: I honestly don't remember what I told the AI Governance plugin during setup. When I run customize, will it show me what's in there?**

Yes. The `/ai-governance-legal:customize` skill in Anthropic's claude-for-legal repository directs Claude to lay out a grouped map of your practice profile, giving a one-line summary of each current value, before asking what you want to adjust. The map has eleven groups:

- Company / who you are
- Regulatory footprint
- Risk posture
- People
- Use case registry
- AI system inventory
- Vendor AI governance
- AI policy commitments
- Impact assessment house style
- Workflow
- Integrations

From there you pick a group or describe the change in your own words.